**Making sure Claude relies on the skill alone**

To see what a skill does when it is all that Claude has to work from, open a fresh chat rather than continuing an existing one. Check memory before typing anything: if it is enabled, switch it off for this one chat ahead of the first message. Next, have Claude invent a realistic input, display it, and apply the skill to it. Claude Academy's AI Fluency for Scientists (beta) course uses this procedure for testing a skill.